An overnight network-monitoring agent on Claude Platform on AWS counts its own tokens and calls a home-made summarizer whenever the conversation gets long. The team would like to delete that code. The agent runs on message threads, the beta (header `message-threads-2026-08-12`) that keeps the conversation on the server between requests.

Compaction at a token threshold covers this need: the API writes the summary once the conversation reaches the threshold. A thread accepts one form of the `compact_20260112` edit, on the Claude API, Claude Platform on AWS, and Claude in Microsoft Foundry. Threads are append-only, so compacting still means starting a new thread from the summary. Continuing from a response that contains a `compaction` block returns a 404 error with `thread_not_found`.

Compaction on demand is not available with threads. If the team wants to pick the moment, it keeps its summarizer and sends the summary in a new create request.